# Four good habits that produce bad `browser_state` blocks

Practices that serve developers well elsewhere cause errors in the Claude API's browser use tool (`browser_toolset_20260801`). All four below concern `browser_state`, the content block in which the application describes its tabs so that the API can render text for Claude.

**Sending only what changed.** Diffs save bytes in many protocols, but `tabs` is never a delta. If three tabs are open and a call altered one, all three are listed. One entry, and only one, carries `"active": true`, while the others can skip the field. The list may be empty when no tab is open.

**Defaulting a list to `[]`.** Serializers often emit empty arrays for tidiness. An empty `state_changes` array is rejected, so the key appears only when the call had side effects:

```python
block = {"type": "browser_state", "tabs": tabs}
if changes:
    block["state_changes"] = changes
```

A related instinct, avoiding duplication, is also wrong here. A tab that the call opened and that remains open at completion belongs in both places: as a `tab_opened` entry in `state_changes`, and under the same `tab_id` in `tabs`.

**Escaping every string on output.** The API already escapes double quotes and backslashes in titles. Doing it first in the application leaves Claude with doubled escapes. The field that does need cleaning is the tab's `url`, which the API renders exactly as given, so a page-supplied URL is sanitized before it enters `tabs`.

**Waiting for the final address.** Resolving redirects before reporting feels more accurate. In a `new_tab` result, though, the entry's `url` is the address at which the tab was opened. The redirect target shows up in later results, which report the tab's URL at that time.